One afternoon a geologist keeps a single long conversation with Claude going. In some turns Claude draws on research tools; in others he just asks it to tidy the wording of a conference abstract. His department head assumes the whole thread will be booked as research spend.

Claude attributes spend reply by reply, not chat by chat. A reply that doesn't use the Claude Science plugin counts as Chat or Cowork spend, even when it sits in the same chat as replies that do. The abstract edits are therefore Chat or Cowork spend. In the other turns, once Claude uses one of the plugin's tools or skills, the rest of that reply counts as Claude Science spend, unless the use came before December 18, 2026 or the organization has restrictions such as HIPAA or customer-managed encryption keys.